Contract-Factory — Sociétés & SIREN, a Claude marketplace plugin from the French company-formation platform Contract-Factory, includes a name check for people about to set up a company in France. Before the user incorporates, the plugin can check whether a company name is already taken. Its listing names a tool called `check_name_availability`, and the plugin's data is sourced from France's National Business Register (RNE).